Anika's monitoring dashboard marks many built-in tool calls as unanswered, including ones made while the sandbox was unresponsive. It looks only for `agent.tool_result` events, and a colleague suggests posting the missing results by hand.

Both ideas need correcting for Managed Agents sessions on Amazon Bedrock (beta). A tool call that goes to the sandbox normally gets a `user.tool_result` event instead of an `agent.tool_result` event. That stays true even when the sandbox does not start or stops answering. The `agent.tool_result` type covers calls that the service ran or ended itself, such as a memory tool call or an interrupted or denied built-in tool call.

Posting results is not an option, because clients cannot send either event. The fix is for the dashboard to accept both types when it reads `GET /anthropic/v1/sessions/{session_id}/events`.